**`s3BucketOwner`: my account ID or my customer's? They hold the bucket.**

Use theirs, assuming their AWS account owns the bucket. When you save storage on an end customer's project for Enterprise Frontier Safeguards (EFS) on Amazon Bedrock, the `--storage-configuration` value of `aws bedrock put-project-data-retention-storage` has three parts:

- `kmsKeyArn` is the ARN of the KMS key.
- `s3BucketArn` is the ARN of the bucket, such as `arn:aws:s3:::amzn-s3-demo-bucket`.
- `s3BucketOwner` is the ID of the AWS account that owns the bucket.

```bash
--storage-configuration "kmsKeyArn=arn:aws:kms:us-east-1:111122223333:key/1234abcd-12ab-34cd-56ef-1234567890ab,s3BucketArn=arn:aws:s3:::amzn-s3-demo-bucket,s3BucketOwner=111122223333"
```

Don't confuse it with `aws:SourceAccount` in the bucket and key policies, which is set to your platform's AWS account ID, not the end customer's.